To find out when a Subtotal connection was created, activated or disconnected, and who did it, a user can pull up that connection's activity history in Claude. To check what one order contained, the user can open that purchase and read off the items, their prices and their quantities. Both views are features of the Subtotal: For Brands plugin in the Claude marketplace.